The gap-surfacer skill, which tracks compliance gaps and notifies their owners in the regulatory-legal plugin of Anthropic's claude-for-legal repository, has two limits on notifications. If the Slack MCP is not configured, it sends no Slack notifications and falls back to flagging in the status report. It also sends no more than one reminder per 7-day period per gap, a rule it sums up as "Nag once, not constantly."